Sharing seed documents during setup sharpens every downstream skill of Anthropic's litigation-legal plugin, and Claude is told to mention this when it asks for them. The request recurs at each section of the interview but is supposed to stay non-pushy. Alongside it, the user is offered default answers and may replace them with freeform overrides, which Claude is to record. This way of running the sections is set out in the `cold-start-interview` skill, found in the GitHub repository anthropics/claude-for-legal.